A home-made script at a language-school enrollment service accepts any tweak that makes the cost column smaller. Half of its "wins" vanish on the next run, and nobody can say why the others worked.

The `hillclimb` command of the Claude API skill applies a stricter loop. Each round it proposes a single change and runs the full evaluation set. It keeps the change only if the number moved and the predicted mechanism also appears in the usage data. After three rounds in a row bring nothing, it stops and confirms the winner on fresh runs.

When Anthropic's September 6, 2026 search on tau2-bench retail lowered Claude Opus 5's effort to `low`, its status line recorded both checks:

```
two runs held-out 42 and 46, mean 44.0 >= floor 43; cost mean $0.1187 <= gate $0.1208; mechanism confirmed (output tokens -34% with calls flat)
```